Failed video conversions pile up at a small streaming service, so a developer writes a Python agent to diagnose them. It should look up error messages online no more than five times, run shell commands, and get direction from an Opus model.

One `tools` list on the Messages API covers this:

```python
tools = [
    {
        "type": "web_search_20250305",
        "name": "web_search",
        "max_uses": 5,
    },
    {
        "type": "advisor_20260301",
        "name": "advisor",
        "model": "claude-opus-5-6",
    },
    {
        "name": "run_bash",
        "description": "Run a bash command",
        "input_schema": {
            "type": "object",
            "properties": {"command": {"type": "string"}},
        },
    },
]
```

`max_uses` caps web search at five uses. The second entry is the advisor tool, which lets the faster executor model consult `claude-opus-5-6` for strategic guidance; it is in beta and uses the header `advisor-tool-2026-03-01`. The third entry, `run_bash`, is a client-side custom tool that takes a `command` string. The executor can use all three in the same turn.